The `oss-review` skill in Anthropic's `ip-legal` plugin (claude-for-legal repository) runs open source license compliance checks, and it tells Claude to read each package's actual license text rather than relying only on metadata. The instruction reads: "Read the actual license text, not just metadata — LICENSE files can be wrong, package metadata can be stale." Classification is therefore meant to rest on what the license text says.